Did a new system prompt line actually make Claude reason more? One response is thin evidence, because under adaptive thinking on the Claude API, Claude decides afresh for every request whether to think. The dependable method runs an identical set of requests with the edit and without it before shipping. The figure to follow over a sample of real traffic is `thinking_tokens`, reported in each response's usage.